**`deny` on a file frame**

`deny` returned for a file frame, the request that Inference hooks send when file checks are on, refuses the upload. Anthropic doesn't store the file and doesn't pass that copy to Claude. Two caveats apply for the AI security server, the verdict service of a Claude Enterprise organization (the feature is limited to those). Text that the app reads from the file itself and sends with the message might not be stopped. And `deny_reason`, unlike on other frames, might never be seen by the member.